Farah develops a weather assistant and has been sizing its instructions, its function definitions and the user's text one at a time, then summing the results in a spreadsheet.

One call to the Claude API's `POST /v1/messages/count_tokens` can carry all of it. The body accepts `messages`, `model`, a `system` array of text blocks, a `thinking` setting and `tools` together:

```json
{
  "messages": [{"content": "Hello, world", "role": "user"}],
  "model": "claude-opus-5-5",
  "system": [{"type": "text", "text": "Today's date is 2024-06-01."}],
  "thinking": {"type": "adaptive"},
  "tools": [
    {
      "name": "name",
      "input_schema": {
        "type": "object",
        "properties": {"location": {"type": "string"}},
        "required": ["location"]
      }
    }
  ]
}
```

Each tool has a `name` and an `input_schema`, the JSON schema for its input. Adaptive thinking means Claude decides when and how much to think, and the accepted `thinking` types depend on the model. The returned `input_tokens` totals messages, system prompt and tools.